**How Claude learns that typing was not allowed**

Claude finds out about a denied text entry through the tool result. The call comes back as an error reading `The user did not grant permission to run 'type'. Do not retry it unless the user asks you to.` The agent's run carries on from there. This result is what the computer toolset, in beta in the Python and TypeScript SDKs, produces when your approval callable, `confirm`, refuses a `type` call; refusing any other tool likewise yields an error result without ending the run.